"The constraint isn't demand. It's change management." That assessment of the market for AI agents followed a forecast that demand over the next two to three years appeared exponential, with the agents needing someone to build and manage them so that clients receive economic value. The opportunity was described as much bigger than it had been two years earlier. The speaker was Justin Spratt of Quantium, an AI and data analytics company headquartered in Australia, in a Q&A with Anthropic.